Suppose you put your LLM gateway key in `ANTHROPIC_API_KEY`, yet the Claude Code session doesn't use it. An LLM gateway is the proxy an organization runs between Claude Code and the model provider. Provided the value really is the gateway key, the remedy is to enable **Use custom API key** in `/config`. Claude Code flags this situation in the `/status` menu with a line labeled `Unused API key`.